**`claude mcp list`, `claude mcp get` and `/tasks` in Claude Code 2.1.359**

`claude mcp list` and `claude mcp get`, two Claude Code commands for MCP servers, were improved on January 5, 2027 in version 2.1.359 to say when the user's claude.ai connectors couldn't be loaded. The same release changed how background MCP tasks are displayed. While such a task runs, `/tasks` shows the server's status message, and when the task completes that message appears in place of the raw task ID.